**Questions from a finance team about thinking on Claude Platform**

*Engineering turned on "thinking" in the Claude API. Is that a new line item?*
No. Thinking, the reasoning that Claude does on a problem before it answers, has no price of its own. Each token of that reasoning is charged as an output token at the output rate of the model in use. The charge applies whether or not the response shows the thinking.

*Some screens show a summary of the reasoning. What does the summary cost?*
Nothing extra. Writing the summary is free, and the charge is for the full thinking behind it.

*Could we save money by hiding the reasoning?*
The `display` value controls how much of the thinking you see, and every value produces the same bill. Pick one for product reasons.

*Which number should we reconcile against?*
Use `usage.output_tokens`, the billed count for the response. It covers the full thinking, so a count of the text that users can read won't agree with it.

*Does the feature add anything to our requests?*
Yes. As long as thinking is active, the Claude API includes a system prompt that supports it.

*We buy through a cloud provider. Is thinking available there?*
Thinking has stable status on the Claude API, Amazon Bedrock, Amazon Bedrock (bedrock-runtime), Claude Platform on AWS, Claude Models on Google Cloud in both the Anthropic managed and the Google managed form, and Microsoft Foundry. The feature is also eligible for zero data retention (ZDR), with restrictions that apply to Covered Models.